`--network=none` is the container flag that denies network access to a local Model Context Protocol (MCP) server:

```
--network=none
```

It suits servers that operate purely on local files or tools, because those need no network at all. When unsure, run MCP servers with no network access unless they demonstrably need it, and know which destinations the remaining servers are expected to reach.